**Q: I've built keyword search for years. For my RAG app with Claude, surely matching the words in the question against my chunks gets the same result as this "semantic search"?**

It doesn't always. Traditional keyword-based search depends on the words matching, while semantic search works from meaning and can find conceptually related content even when the exact words differ. Take the question "How many bugs did engineers fix this year?" and two chunks from a report. A medical chunk contains the word "bug", and a software chunk uses the wording "infection vectors". The shared word appears in the medical chunk, although the question is about engineering work. Semantic search compares text embeddings, numerical representations of meaning, for the question and each chunk, which is why it is the most common approach in RAG (retrieval-augmented generation) pipelines.